**Browser automation is all I/O, so surely the Python driver methods for Claude's browser toolset must be `async def`?**

They aren't in Anthropic's Python example. For the browser toolset class (beta), the sample driver uses ordinary synchronous methods, `def navigate`, `def screenshot`, `def left_click` and `def close`, and runs with the `Anthropic()` client:

```python
def left_click(
    self, context: BetaToolsetCallContext, input: BetaBrowserLeftClickInput
) -> None:
    self.backend.click(input.target, input.tab_id)
```

The asynchronous style belongs to the TypeScript version. There, the action members are declared `protected override async` and return Promises:

```typescript
protected override async left_click(
  ctx: BetaToolsetCallContext,
  input: BetaBrowserLeftClickInput
): Promise<void> {
  await this.backend.click(input.target, input.tab_id);
}
```

TypeScript's `close` differs slightly from the actions, since it has no `protected` modifier: `override async close(): Promise<void>`. In both snippets, `backend` is your own browser automation wrapper.